**`"summarized"` shows too much in my status feed**

*Claude Opus 5.6 agent. I wanted status notes between tool calls, and now reasoning is mixed in. Narrower option?*

Switch the `display` value to `"updates"`. It returns a summary of each progress update, meaning text between tool calls longer than a sentence or two, and keeps the reasoning hidden. The mixing you saw is how `"summarized"` works: it returns both kinds of summary together.

In the Python SDK, the `thinking` value becomes:

```python
thinking = {
    "type": "adaptive",
    "display": "updates",
}
```

The `"updates"` value is in beta, so the request to `claude-opus-5-6` also needs the `thinking-display-updates-2026-08-18` beta header. Your feed then renders each `text` block and each non-empty `thinking` block in order.